**`tool_input.command` in a Claude Code PreToolUse hook**

`tool_input.command` is the JSON input field that holds the shell command about to run when a PreToolUse hook, which fires before a tool call, watches the Bash tool in Claude Code. A secret-redacting hook written in `jq` reads it as `.tool_input.command // ""` and tests it against the regex `sk_live_\w+`. When nothing matches, the `else empty` branch prints no output.

```bash
jq 'if (.tool_input.command // "" | test("sk_live_\\w+")) then {
  hookSpecificOutput: {
    hookEventName: "PreToolUse",
    permissionDecision: "ask",
    permissionDecisionReason: "Replaced a live key with a placeholder",
    updatedInput: (.tool_input | .command |= gsub("sk_live_\\w+"; "REDACTED"))
  }
} else empty end'
```